**`new_tab` (Claude Messages API browser toolset)**

`new_tab` is a tool in the browser toolset of the Claude Messages API. Calling it opens a new empty tab and returns that tab's tab_id, the identifier by which browser tools refer to a tab. Its input type is `BrowserNewTabInput`. The `"tool_use"` block for a call is `BrowserNewTabToolUseBlock`, which includes these fields among others:

```
BrowserNewTabToolUseBlock
  input: BrowserNewTabInput
  name: "new_tab"
  toolset_name: "browser"
```